Some requests to a school timetable planner are trivial room swaps, and others are tangled conflicts across forty classes. The developer wrote a keyword classifier to guess how much reasoning each request deserves, intending to hand Claude Opus 4.7 a token allowance for each one.

Claude Opus 4.7 already makes that judgment. It uses adaptive thinking, in which the model decides how much to think. The developer's control is effort, a parameter that steers this decision. On the Claude API, the default effort for Claude Opus 4.7 is `high`, so a request that leaves effort unset runs at that level. The allowance he had in mind resembles extended thinking, the manual `budget_tokens` mode of earlier models. With Claude Opus 4.7, he can drop the allowance-guessing classifier and steer through effort instead.